**Q: How does stage 3 of Claude Security's attack-surface-analysis pipeline treat what stage 2 hands it?**

With verification first. Step 1 of the Configuration Interaction Audit (stage 3, in the Claude Security plugin for Claude Code) tells Claude to record the pin given in its starting instructions, the reference to which every claim is relative. When a stage-2 handoff exists, Claude compares the handoff's pin with its own before using anything else in it. The handoff's authentication boundary locations and recorded enforcement points then seed the inventory of security enforcement points built in step 2. Each one must be verified against the code before use, since they are leads and never substitutes for that inventory.